**I run our company's Team workspace. I assumed Team and Enterprise organizations got general availability of MCP elicitation at the same moment as the individual plans. Is that right?**

No. When Anthropic's Claude changelog announced that Model Context Protocol (MCP) elicitation was generally available in Claude and Claude Code, that status covered the Pro, Max, and Ultra plans. For Team and Enterprise organizations, the changelog described the feature as still rolling out at that point. Elicitation lets an MCP server stop mid-call to request your input through a form or a link, and in Team and Enterprise organizations, as on the other plans, it works with servers that support it.